**Where Claude's Zoom plugin keeps its Windows C++ video guidance**

A developer writing a C++ application on the Zoom Video SDK for Windows is served by one particular skill in Anthropic's `knowledge-work-plugins` repository on GitHub. Five phrases are listed as its triggers: "video sdk windows", "windows video sdk", "video sdk raw data windows", "windows custom video" and "c++ video sdk". The front matter also carries the setting `user-invocable: false`. This skill is named `video-sdk/windows`, and it ships as part of the partner-built Zoom plugin, at `partner-built/zoom-plugin/skills/video-sdk/windows/SKILL.md`.